**I'm new to all this and want to run an online event inside a Unity scene with our company's look. Am I right that the Zoom plugin for Claude covers something like that?**

Yes. The partner-built Zoom plugin in Anthropic's `knowledge-work-plugins` repository has a `video-sdk` skill, and the first of its five Unity scenarios for the Zoom Video SDK is called "Interactive virtual events." It describes sessions based on Unity scenes that carry branded interaction elements, which matches the company look you want. The scenario names two further ingredients: participant controls that work at runtime, meaning while the Unity application is running, and custom overlays.